**I filled in the Client Settings dialog in the web MCP Inspector. Where did those values end up, and what happens if I also pass client flags on the command line?**

The web client's **Client Settings** dialog writes to `~/.mcp-inspector/storage/client.json`. This file holds the MCP Inspector's install-level client settings: the client metadata URL, the enterprise IdP (identity provider) and the web callback path.

When a flag and the file both supply a value, the flag wins. Three command-line flags override `client.json`:

- `--client-id`
- `--client-secret`
- `--client-metadata-url`

For example, if `client.json` has one client metadata URL saved and you start the Inspector with `--client-metadata-url` pointing at another, the Inspector uses the URL from the command line.